**A volunteer developer with only weekends to spare**

One volunteer maintains a food bank's pickup-routing assistant. She wants Claude Haiku 5.5 to check dozens of donor sites in one script, but she cannot patch servers, audit a sandbox or spend weeks tuning instructions.

Anthropic-managed programmatic tool calling, in which Claude writes code that calls her tools inside a code execution container, answers each worry with one advantage:

1. It is safe and secure by default.
2. It is enabled with a tool definition, leaving no infrastructure to run.
3. Its environment and instructions are optimized for Claude.

She needs the code execution tool at version `code_execution_20260120` or later and a supported platform and model. Claude Haiku 5.5 on the Claude API's Messages API qualifies. Claude Haiku 4.5 accepts that tool version but doesn't support programmatic tool calling, and the feature is not available in Managed Agents.